**Permission denied that doesn't clear**

A short pause and a second attempt, either reopening the session or dispatching again, is the first response when Claude Code reports permission denied while starting a background session, and a message about an npm update calls for waiting until that update is done. Failure that continues with no npm install active has another explanation: the user lacks the ability to run the installed Claude Code binary. Inspecting permissions on the binary and its directory, or reinstalling Claude Code, addresses this lasting form of the `EACCES` error.